The `client_id` URL of a Client ID Metadata Document has a required shape in Model Context Protocol (MCP) authorization, version 2026-07-28. It MUST use the "https" scheme and MUST contain a path component, as in `https://example.com/client.json`. The MCP client also MUST host its metadata document, the JSON file that describes the client, at an HTTPS URL.